An organization owner in Claude for Government can set Config values that reach only the people who belong to a given directory group and also to the owner's organization. Those values are organization group settings. A tenant administrator has a different option, with values that are resolved after the tenant level and before the organization level in the chain. That level, which tenant administrators manage, is called tenant-wide group settings.